A product manager keeps hearing that customers are asking for the same missing capability and naming the same rival, but she has only anecdotes from the sales floor. She wants to see what customers are actually saying across many conversations. The Claap plugin for Claude lets Claude search every call recorded in Claap in two ways: semantically, which matches on meaning, or by keyword, which matches on exact words. The calls are already labelled by pain point, objection, feature request and competitor mention. She can therefore ask Claude to find calls tagged with a feature request, or those where a competitor came up, and the labelling Claap has already done supports the search.